Before adding a new tool for her sister's jewellery shop, a bookkeeper likes to know which outside service it talks to. She has been asked to look over a Claude add-on that writes shop listings, and she wants the name and address of whatever it connects with.

For the Create Listing for Etsy plugin in the Claude marketplace, the answer is Makebox. The plugin's list of what's included names one connector, Makebox, and the address it connects to is `mcp.makebox.ai`. The connector comes bundled alongside the plugin's seven skills, which cover jobs such as creating an Etsy listing from a photo, adding options and sizes, and writing text for Printify products. The bookkeeper can record the connection as Makebox at `mcp.makebox.ai`.